For Claude to reach a GitHub repository, Google Drive or a data warehouse from Slack, someone has to supply credentials in a separate step. In Claude Tag that person is an Owner or a Claude Tag admin of the Claude organization, and the credentials are kept on Anthropic's side, not inside Slack. None of this access comes from installing the Claude app in the workspace.